Build a prototype, put many internal users on it, and start acting on what they report: this loop became the Claude Code team's planning process once engineering speed and throughput changed. Discussions in pull requests or prototypes took over from design docs, and product reviews were few because the space moves fast. The goal was to do just the right amount at the right time, much as JIT compiling does. Fiona Fung, presenting at Code w/ Claude SF 2026, called this just-in-time (JIT) planning.